If a Claude Code cloud session compacts at a size other than the one on the user's account, start with the session type. Self-hosted sessions, cloud scheduled tasks and project threads never pick up the account's saved auto-compact window. For most other user-started cloud sessions, including ones launched at claude.ai/code, the saved size applies, so look for an override such as a value in the repository's `.claude/settings.json` or a `CLAUDE_CODE_AUTO_COMPACT_WINDOW` variable in the cloud environment.